A developer at a 3D-printing bureau reasons that Git is a full backup: if the quoting channel's Claude setup is ever needed again, the old Terraform file can rebuild it. He is about to destroy the channel's resource on that assumption.

The file is incomplete as a record. An `anthropic_beta_claude_tag_slack_channel` resource in Anthropic's Terraform provider manages a Slack channel in Claude Tag, but some of the channel's configuration never appears in Terraform. The channel's list of plugins is one example. Destroying the resource removes the channel from Claude Tag and deletes that unseen configuration as well, with no undo.

Before deleting the resource block and running the final `terraform apply`, he should open the channel in claude.ai and see what is set there. The Claude Tag API behind these resources is in beta and serves Claude Enterprise organizations only.